**Q: So with the ranked causes from root-cause-capa, I start at number one and work down, right?**

That isn't the intended use. In the root-cause-capa skill of the Claude for Manufacturing plugin, candidate causes are ranked by evidential strength, and every candidate carries two tests: one that would confirm it and one that would kill it. Those tests turn the list into a plan, because the quality engineer picks the cheapest discriminating test instead of working top-down. In the skill's illustrative hardness example, the confirming test is to hardness-test three retained parts from each lot. The killing result would be LOT-77188 parts, from the other lot run on the same cell, showing the same drift on re-measure.